# Ranking Without Deciding in the hiring-screener Skill

The hiring-screener skill belongs to Anthropic's small-business plugin, published in the GitHub repository anthropics/knowledge-work-plugins. It scores job applicants against a rubric, a set of weighted criteria for the role. Its gotchas file catalogues failure modes, and two of them concern points where Claude could take over a judgment that belongs to the business owner.

The first is deciding the hire. The skill tells Claude to hand over a ranking ordered by the rubric, with evidence behind each score, and not to announce a winner with a line such as "Marcus is your hire." The stated reason is that the owner holds context no resume carries: a reference they trust, how the person would fit the crew, and what happened in the interview room. According to the file, presenting a ranking as a decision strips that context away and places responsibility where it does not belong.

A useful ranking also surfaces trade-offs. The file's good example, written with sample candidates, reads:

```
"Ranked by the rubric: Marcus 89, Dana 84, Priya 81. Evidence on each below.
Dana scores lower on rooftop specifically but higher on customer contact,
which you weighted at 20 — worth a look if that's the bigger gap on the crew."
```

Dana ranks second, yet she scores higher on a criterion the owner chose to weight. The message raises that point and leaves the owner to judge whether customer contact is what the crew lacks most.

The second failure mode comes after the choice is made. Pushing the new hire to Gusto as one more item on the onboarding checklist is listed as a mistake, called auto-creating the payroll record. The skill instructs Claude to display the exact values, get the owner's confirmation on each, and hand off only after that.